Reusing a proven helper seemed safe. A developer adding a packing-list agent to a camping store's site copied the text-joining function from an older Messages API chatbot and pointed it at a Claude Managed Agents session stream. Events flow, yet the joined text stays empty.

The helper looks for `content_block_delta`, which is the Messages API name. Live previews, the Managed Agents feature that streams assistant text during generation, use a different wire format whose delta type is `content_delta`:

```json
{"type": "event_delta", "event_id": "sevt_01abc...", "delta": {"type": "content_delta", "index": 0, "content": {"type": "text", "text": "Here is the summary"}}}
```

Messages API accumulator code therefore does not carry over unchanged. The developer needs to match `event_delta` events, read `delta.content.text`, and key the text by `(event_id, index)`. The Python, TypeScript and Go SDKs include an accumulator helper for this format.